Working with milestones in a TestDino project from an AI coding agent comes down to four actions: browsing, inspecting, creating and updating. Four release tools handle this work, namely `list_releases`, `get_release`, `create_release` and `update_release`. The instructions that tell Claude when to use these tools are in a skill named `testdino-releases`, one part of the TestDino plugin in the anthropics/claude-plugins-community repository on GitHub. Its description treats "releases" and "milestones" as two names for the same thing.